Desktop work, where Claude sees screenshots and controls the mouse and keyboard, needs a driver for the beta computer toolset in Anthropic's Python or TypeScript SDK. Two of the four listed partners publish one, namely Daytona and E2B. A project that also wants a browser toolset driver from the same partner has a single match among those listed, and it is E2B.